During match days, a football fan app receives comments faster than its volunteer reviewers can read them, so abusive remarks stay visible through halftime. The fallback, a simple pattern matcher, reacts instantly but hides friendly banter and lets veiled insults through.

This is the gap that content moderation with Claude fills. Traditional machine learning approaches, such as bag-of-words models or simple pattern matching, often have difficulty capturing the tone, intent and context of content. Human moderators excel at understanding meaning, but they need time to review each item. Claude combines semantic understanding, meaning a grasp of what a comment actually says, with the ability to deliver moderation decisions quickly.

To prepare, the developer should collect banter that must stay and veiled abuse that must go, include the difficult cases, and derive the app's moderation categories from that set.